`get_organisation_info` and `get_organisation_financial_year` are two tools in the Xero connector that the month-end-prep skill of Anthropic's Small Business plugin relies on. The first returns the organisation's base currency and country. The second returns its financial year end. The skill's Xero reference, `xero-reconcile.md`, carries a warning about these names: they come from the connector's published surface, and each one should be confirmed against the connected server before the first live close.